**`refresh_token` in MCP client metadata**

`refresh_token` is the value that a Model Context Protocol (MCP) client SHOULD include in its `grant_types` client metadata when it wants refresh tokens. The guidance in the 2026-07-28 MCP authorization specification for HTTP-based transports applies to both OAuth and OpenID Connect. Such a client MUST keep refresh tokens confidential in transit and in storage, as OAuth 2.1 Section 4.3 specifies. Listing the grant type is no guarantee: the client MUST NOT assume refresh tokens will be issued, since the authorization server retains discretion.